**Q: What do `analytics.usage` and `analytics.cost` return? Python.**

In the Anthropic Python SDK's beta namespace, `client.beta.organization.analytics.usage.list(**params)` sends GET /v1/organizations/analytics/usage and returns `SyncReportPageCursor[BetaAnalyticsUsageItem]`. Its cost counterpart, `client.beta.organization.analytics.cost.list(**params)`, sends GET /v1/organizations/analytics/cost and returns `SyncReportPageCursor[BetaAnalyticsCostItem]`.

Neither uses `SyncPageCursor`, the page class returned by analytics resources such as `summaries` and `users`. They are also distinct from `usage_report` and `cost_report`, which have their own paths and return `BetaAnalyticsUsageReportTimeBucket` and `BetaAnalyticsCostReportTimeBucket` items. `list` is the only method on both `usage` and `cost`.